Whenever the server refuses one of its agent's commands, a map-tile rendering service throws the whole job away and starts a fresh session from the beginning. The developer assumed a refusal ends the run, and long renders keep repeating work that was already done.

The restart is unnecessary. In Claude Managed Agents, the `auto` permission policy has the server evaluate each tool call, and a call rated high-risk is denied without stopping the session. The tool does not run. The agent receives an error tool result with `is_error: true` and this text:

```
Permission to use {tool_name} has been denied.
```

The session then keeps running. The rendering service can drop its restart logic and continue following the same session. It has no approval to send for that call either, because a client cannot override a denial that the server made under `auto`.